**Five wrong assumptions about webhook-triggered self-hosted workers**

Each item concerns Anthropic's sample Python handler for Claude Managed Agents (beta, header `managed-agents-2026-04-01`). It reacts to `session.status_run_started` by claiming queued work items and running them on your host.

**"Every delivery gets its own sandbox."** It doesn't. One process runs all claimed items, and separate deliveries proceed concurrently over a common filesystem that includes `/workspace` and `/mnt/memory`. Sessions attaching the same memory store have to be isolated.

**"I'll sort out the working directory after launch."** `/workspace` has to exist on the handler host, writable by the handler's user, before startup.

**"Authenticating the client is enough."** `ANTHROPIC_ENVIRONMENT_KEY` goes to `anthropic.AsyncAnthropic` as `auth_token`, and then again as `environment_key` to both `client.beta.environments.work.poller()` and `handle_item()`. Those two calls also take `ANTHROPIC_ENVIRONMENT_ID` as `environment_id`.

**"`handle_item()` is a polling loop."** It deals with one already-claimed item: skills are downloaded, tool calls are run, results are posted, and the method returns. TypeScript names it `handleItem()` and Go names it `HandleItem()`.

**"Stopping the process abruptly is as good as a clean exit."** A running item needs time to upload changed memory files and delete its store directories. The handler provides that time by canceling the tasks it tracks in a set named `inflight` and waiting for them:

```python
async def shutdown() -> None:
    for task in inflight:
        task.cancel()
    await asyncio.gather(*inflight, return_exceptions=True)
```